**Questions and answers: the reviewer agent in the road trip planner quickstart**

**Where does the reviewer come from?**
In Anthropic's road trip planner quickstart for Claude Managed Agents, `ant apply` creates it alongside three other resources: a vault, an environment restricted to `developer.nps.gov` and `api.windy.com`, and the planner agent. The reviewer is configured with Opus and a review-only prompt. All four IDs land in `claude-lock.json`.

**How is it connected to the planner?**
The planner, which has bash enabled and both `web_search` and `web_fetch` disabled, has a `multiagent` coordinator roster, a list naming the reviewer's file.

**How can the connection be confirmed?**
Check that the lockfile lists four resources, then run:

```bash
ant beta:agents retrieve --agent-id "$(jq -r '.resources["./agents/roadtrip-planner.md"].id' claude-lock.json)" --transform multiagent
```

The output should include the reviewer's ID and version in the roster.

**What happens after the reviewer is edited?**
Re-running setup produces a new agent version, as it does for any agent update, and new trips use it. A reviewer update additionally re-pins the planner's roster.

**Can the browser talk to the reviewer directly?**
No. The app never accepts the reviewer's agent ID. Reviewer threads sit within the planner's sessions and cannot be addressed from the browser.

**When does the review show up in the demo?**
It is step 4 of the README's four steps, which are done in order, after the vault demo (step 2, which needs a real conversation first) and the `agent_with_overrides` model picker (step 3). Step 4 calls for a full itinerary request, not a one-fact question.